Lucía's payment-reminder button sometimes fails, yet the `try`/`catch` block that she wrapped around the call never fires. She suspects that the errors are vanishing.

They arrive as return values. In the Actions Specification (v2) of the email-agent demo in the anthropics/claude-agent-sdk-demos repository, the TypeScript method `ActionsManager.executeAction()` catches anything thrown by an action's handler (the function that does the work) and doesn't rethrow it:

```typescript
} catch (err) {
  error = err.message;
  result = {
    success: false,
    message: `Action failed: ${error}`
  };
  context.log(`Action failed: ${error}`, "error");
}
```

The caller receives a result with `success: false` and the message "Action failed: " followed by the error text, and `context.log` gets the same text at the `"error"` level. The failed execution is still written to the log file in `agent/custom_scripts/.logs/actions` with its error message. Lucía should check `result.success` after each call.